Whether Claude on Claude.ai hands over something to manipulate or something to watch depends on how the request is worded. A plain "explain" tends to yield a demonstration that arrives pre-loaded. A learner who wants an empty canvas to fill and drag around should say that they want to "mess with" the data, "watch what happens," or "feel why" an effect occurs. These phrases are verbs of interaction, and Claude treats them as a cue to build a hands-on visual.